**Running Opus 5.6 or Fable 5.2 browser agents on AWS**

Teams that want Claude Opus 5.6, Claude Sonnet 5.6 or Claude Fable 5.2 to operate webpages or a desktop will not find those models on Amazon Bedrock's list for the browser and computer use SDK toolsets (Python and TypeScript). Another AWS offering has all three, along with Claude Fable 5.1 and 5, Claude Opus 5.5, 5 and 4.8, Claude Sonnet 5.5 and 5, and Claude Haiku 5.5, though it omits every Claude Mythos model. That offering, in beta through the Messages API, is Claude Platform on AWS.